A nonprofit's communications director knows what he wants to ask about his Realize advertising, such as how the campaigns performed or whether conversions are tracked, but has no idea which tool answers which question. The Realize Plugin in the Claude plugin marketplace includes `realize-analyst` for exactly this kind of request. It is meant for use when someone asks in natural language about Realize campaigns, accounts, conversion tracking or performance data. Its job is routing: it sends the request to the right Realize MCP tool or tools, where the Realize MCP is the plugin's connection to `mcp.realize.com`. A single question may go to one tool or to several. The director phrases his question in ordinary words, and `realize-analyst` handles the choice of tools.